The cadence vs lookback consistency check is a rule in the launch-your-agent skill's founder interview for Claude Managed Agents. It catches a run frequency that disagrees with the data window the agent looks back over. A daily run with a 14-day lookback, for example, yields mostly repeated content every run. The skill resolves the mismatch on the spot, rather than deferring it silently, with one question offering a shorter window, a less frequent run, or a memory store that tracks what has already been reported.